# Code review: a Python migration to Claude Sonnet 5.6

The pull request moves a service from Claude Sonnet 5 (`claude-sonnet-5`) to Claude Sonnet 5.6 on the Claude API, using the Python SDK. The first revision looked like this:

```python
import anthropic

client = anthropic.Anthropic()

response = client.messages.create(
    model="claude-sonnet-5-6",
    max_tokens=4096,
    messages=[{"role": "user", "content": "Summarize this changelog"}],
)
```

**Model ID: approved.** `claude-sonnet-5-6` is right for the Claude API. Nothing needs pinning beyond it, because the ID is fixed and has neither a date suffix nor a separate alias. The same string works on Claude Platform on AWS, on both the Anthropic managed and Google managed forms of Claude Models on Google Cloud, and on Microsoft Foundry.

**Effort: please make it explicit.** Effort governs how much the model thinks. This call sets none, so it now gets `medium`, where Claude Sonnet 5 defaulted to `high`. State the intended level, for example:

```python
output_config={"effort": "medium"},
```

**Other call sites: please audit.** Coming from Claude Sonnet 5, a request fails on Claude Sonnet 5.6 if it disables thinking or forces tool use (tool choice `any` or `tool`), and edits to earlier turns also return errors.

**The service still on `claude-sonnet-5-5`.** When that Claude Sonnet 5.5 service moves, its main concerns are that thinking can't be turned off and that editing earlier turns errors by default. Its default effort makes the same `high` to `medium` drop.

**Pricing: no rate change.** Claude Sonnet 5.6 has the same input and output prices as Claude Sonnet 5, and the same price per token as Claude Sonnet 5.5.